**Q: Claude in Chrome always asks before it sends or submits anything, right?**

Don't assume so. Whether Claude in Chrome asks for approval before clicking "send," "publish," "post," "submit," or a similar action button depends on two things: what you requested and which permission mode you're using. The actions in question include sending emails, posting to social media, submitting forms, and messaging other people on your behalf.

If you want to review these actions before they happen, state that in your prompt, and consider switching the permission mode to Manually approve. In the classic side panel, that same mode is called Ask before acting.